**A Code session that ignores the configured starting effort**

If the default model in Code doesn't use the starting effort level configured for Claude Desktop on third-party (3P), check Claude Code's own configuration. A `CLAUDE_CODE_EFFORT_LEVEL` environment variable wins over the configured starting level, and so does an `effortLevel` value in Claude Code's settings. The Claude Desktop key that they outrank is `defaultModelEffort`. A model's `maxEffort` cap works differently, since in Code sessions it limits Claude Code's own effort settings.